**Q: Our customer table has a single `efs_ok` boolean that we set when the eligibility match succeeds. Is one column enough?**

One flag collapses three different states of Enterprise Frontier Safeguards (EFS) onboarding:

1. **On the list.** A customer who has a direct agreement with you and appears on Anthropic's eligibility list is eligible. The list gives no approval.
2. **Marked.** Your platform marks the customer's user profile as eligible. This step is needed precisely because list membership isn't approval.
3. **Approved.** Anthropic decides on the marked profile, usually within seconds, and can still decline it.

A flag set at the first state would report customers as ready when nobody has marked them or when Anthropic turned them down. Track the three separately, and take the approval from `programs.efs.status` on the user profile.